# Reference: the permissions Claude in Chrome requires

Claude in Chrome is a browser extension that lets Claude read, click and navigate websites with you, with tasks started from its side panel, Claude Cowork or Claude Code. Installing and using it requires granting these Chrome permissions.

| Permission | Purpose |
|---|---|
| `debugger` | Controlling the browser on request: clicks, typing, screenshots |
| `scripting` | Reading webpage text |
| `tabs` | Opening, closing and switching tabs |
| `tabGroups` | Keeping Claude's tabs in a separate colored group, apart from personal browsing |
| `system.display` | Learning the screen size so that clicks land accurately |
| `webNavigation` | Intervening when you are on a high-risk website |
| `sidePanel` | Appearing as a panel at the side of the browser |
| `storage` | Keeping preferences after the browser is closed and reopened |
| `unlimitedStorage` | Storing more local data than Chrome's normal limits for extensions |
| `alarms` | Running scheduled tasks at times you pick |
| `notifications` | Alerting you when a task is finished or needs your action |
| `offscreen` | Playing notification sounds in the background |
| `downloads` | Downloading files from websites and opening them when you ask |
| `declarativeNetRequestWithHostAccess` | Identifying the extension to Anthropic's servers, which helps Anthropic understand usage and troubleshoot issues |
| `nativeMessaging` | Integrating with Anthropic products on your computer, such as Claude Desktop or Claude Code, once Anthropic enables that capability |

The `nativeMessaging` permission is required at installation even though the capability it serves depends on Anthropic turning it on.

With these permissions Claude deals with websites directly on your behalf. Anthropic has enhanced the extension with safety classifiers and still describes it as risky, so review "Use Claude in Chrome safely" before using it.